Every Monday, an engineering manager at a travel booking firm types last week's Claude API spending into a spreadsheet, one day per row. She wants a script to fetch it.

The Cost API in Anthropic's Admin API returns daily cost data from a GET request to `cost_report`. It needs an Admin API key from the Claude Console. In Python, following the Claude Cookbook:

```python
import os, requests
from datetime import datetime, time, timedelta

days_back = 7
end_time = datetime.combine(datetime.utcnow(), time.min)
start_time = end_time - timedelta(days=days_back)
response = requests.get(
    "https://api.anthropic.com/v1/organizations/cost_report",
    headers={
        "anthropic-version": "2023-06-01",
        "x-api-key": os.getenv("ANTHROPIC_ADMIN_API_KEY"),
        "Content-Type": "application/json",
    },
    params={
        "starting_at": start_time.strftime("%Y-%m-%dT%H:%M:%SZ"),
        "ending_at": end_time.strftime("%Y-%m-%dT%H:%M:%SZ"),
        "bucket_width": "1d",
        "limit": min(days_back, 31),
    },
    timeout=30,
)
```

Both timestamps are snapped to the start of the day in UTC. `bucket_width` sets one-day intervals, and `limit` stays within the maximum of 31 days per request. Priority Tier costs never appear in this endpoint.